**Q: I'm in procurement, not a lawyer. Am I right that the claude-for-legal vendor review skill will stop and check with me before setting up signatures?**

Correct, provided the configuration records that role. Before generating a signature envelope or routing for countersignature, Anthropic's vendor-agreement-review skill in the claude-for-legal repository has Claude read `## Who's using this` in `~/.claude/plugins/config/claude-for-legal/commercial-legal/CLAUDE.md`. If the Role is Non-lawyer, it shows a warning: "This step has legal consequences (signing binds the company to the whole agreement). Have you reviewed this with an attorney?" The skill tells Claude not to proceed past this gate without an explicit yes.